**Q: Half the proxy rule events in our activity feed have an empty `methods` array. That means those rules match nothing and are effectively dead, right?**

No, it means the reverse. In the Claude Compliance API (`GET /v1/compliance/activities`), the `methods` field on `ccr_agent_proxy_rule_created` and `ccr_agent_proxy_rule_updated` activities lists the HTTP methods that an agent proxy rule matches, such as `GET`. An empty list means the rule matches every method.

An agent proxy rule decides what happens to a session's matching outbound requests, so a rule with `"methods": ["GET"]` is limited to `GET` requests, while one with `"methods": []` has no method restriction. On the updated activity, the list shows the methods matched after the update. To learn whether a rule is switched off, check its `mode` field for `"disabled"`.